**For a dry run, can I attach a throwaway key to an EFS customer workspace and clean it all up afterwards?**

You won't be able to clean up fully. On Claude Platform, attaching a key to a workspace that uses Enterprise Frontier Safeguards (EFS) and is linked to a customer is permanent. Anthropic keeps a record of the key, and you can't delete it. Archiving the workspace doesn't let you remove that record, and neither does deleting the customer's user profile on top of that.

Treat the attach as final: confirm that the key is the one your customer intends to use and that its AWS account, Google Cloud project or Azure tenant is theirs. The key itself is optional for a customer who holds their own bucket.